**Q: My reading is that the Advanced tier is a stretch goal for typical companies but the starting point for high-stakes ones. Do I have that right?**

That matches Anthropic's guide "Zero Trust for AI Agents". Advanced, the highest of its three capability tiers, is aspirational for most organizations and goes beyond what they need day to day. It becomes the baseline where the stakes demand it: highly regulated industries, national security applications, and deployments where a breach carries severe operational or financial consequences. The guide also makes Advanced the baseline if your threat model includes sophisticated adversaries or your regulatory environment leaves little room for error. Most other organizations will find, according to the guide, that Enterprise-tier controls satisfy their risk tolerance.